**Review of a help desk runbook: resume errors in Claude Desktop SSH remote sessions**

*Draft step 1: "If the user sees `Couldn't resume that session.`, treat it as a network fault."*
Change this. The message calls for checking the conditions for resuming. The related error `This session can only continue on Amazon Bedrock.`, whose details read `Claude Code wasn't started, because this session can only continue on Amazon Bedrock.`, calls for confirming that the device, the host and the session file still meet those conditions.

*Draft step 2: "Reproduce problems on the host with `sudo claude`."*
Remove it. `sudo claude` can write the session file as root, which is one cause of `The host says that another user owns or can change that session's file`. A mode of `0664` is another. The step should check owner and mode under `~/.claude/projects`.

*Draft step 3: "A session with correct permissions always resumes."*
Claude Desktop checks the files again at the first message and refuses one that records a deferred tool call. The details mention a file that `holds a command that would run by itself`.

*Draft step 4: "For `Resumed sessions need Amazon Bedrock's own address, which isn't set on the host.`, add providers to `allowedProviders`."*
Add a condition. The list in the host's managed settings should be widened only if a new session fails as well. Even then, add only the provider in use, and nothing other than `bedrock` and `mantle`. The step should also give the older wording, which begins `A resumed session can only use Amazon Bedrock's own address` before Claude Desktop 19.9903.0, and tell users that they can start a new session or resume in a terminal on the host.